**After a couple of setup attempts on our Claude Enterprise MCP tunnel, there's a certificate authority left over that nothing relies on. I hate loose ends. Am I stuck with it, or is there a supported way to kill it off?**

There is a supported way: revoke it. For MCP tunnels in Claude Enterprise, revoking an unused CA (certificate authority) counts as a setup repair, one of two that Anthropic groups under "Setup repairs". The other is running setup again.

Note the word "unused". The repair is described for a CA that is not in use, so confirm that the leftover one really isn't the CA your working tunnel depends on before you revoke anything.